**I've started a helper that swaps each `tool_reference` for the real schema before my next Claude API call. Anything tricky about the format?**

You can delete the helper. A `tool_reference` block points to a tool that tool search discovered, for example `{"type": "tool_reference", "tool_name": "get_weather"}`, and the Claude API automatically turns it into the full tool definition before Claude sees it. Developers never do this expansion themselves.

Your responsibility is the `tools` parameter: it must contain the definition for every tool that a reference can point to, including those marked `defer_loading: true`. Send that same array with each request and pass the assistant's content back unchanged. The API expands references throughout the conversation history. Tool search is available on Claude 4.5 and later models.